**Choosing a per-call value in an MCP Inspector load test**

For a counter that follows start order and begins at `1`, put `{{seq}}` in the argument. To identify the worker making the call, counted from `0`, use `{{worker}}`. A new random v4 UUID on every call comes from `{{uuid}}`. A random integer in a range, with both ends included, comes from `{{rand:<min>-<max>}}`, as in `{{rand:1-50}}`. The MCP Inspector checks that range early: reversed or out-of-range bounds end the run with exit code `1` (`load_args_invalid`) before any connection is made. These tokens are the placeholders of a `--load` run.